**Decision guide: where to start with Workload Authorization Grant**

Workload Authorization Grant (WAG) is an open standard that gives each agent a traceable identity and scoped access to tools and systems. The right first step depends on what you run or build. Availability below is as of December 8, 2026.

**You administer Claude Tag.** WAG was in public beta in Claude Tag, and the Claude Tag docs are the starting point. Admins decide which Slack channels can reach a given system by using federated agent access.

**You build agents on Claude Managed Agents.** Support here was a private beta, so you had to request access. The beta covered hosted deployments as well as self-hosted ones.

**You build an MCP server.** MCP servers are on the accepting side of WAG, and two routes exist. You can learn to accept WAGs from Claude Managed Agents. Alternatively, the protocol extension adds support for any agent platform.

**You prefer not to trust each agent platform separately.** An identity provider (IdP) can sit between agents and MCP servers, which leaves a server with only the company's identity provider to trust. Check the provider's status first: Defakto, an agentic IdP, supported WAG on that date, while Okta was still building support.

**You build an agent platform or another tool.** Read the WAG specification, and follow the development of the standard on GitHub.